**The Zoho Bigin connector is read-only, right? Just lookups?**

No, it writes as well as reads. The Claude marketplace listing for Bigin by Zoho CRM says the connector can help with "Creating, updating, and retrieving customer records", so adding a new record or changing an existing one is within its described scope. Lookups are covered too, since the listing also names searching for and retrieving customer information. The kinds of things it can help manage are contacts, companies, deals and pipelines, where a pipeline is the sequence of stages that deals move through.